**`oidc.scopes` and the Okta `groups` scope**

`oidc.scopes` in the Claude apps gateway's `gateway.yaml` lists the scopes that the gateway requests from the identity provider. With Okta, the `groups` entry matters: Okta emits groups only when that scope is requested and the Okta app's groups claim filter allows them. Both conditions must hold. A gateway whose managed policies match on groups, such as a policy for `contractors`, includes the scope like this:

```yaml
oidc:
  scopes: [openid, profile, email, offline_access, groups]
```